**Q: Region and credentials are configured for Claude Desktop on Google Cloud's Agent Platform. Do I also have to name the models, or is that optional?**

You have to name them. Deploying Claude Desktop on 3P (third-party inference provider) with Google Cloud's Agent Platform, formerly Vertex AI, requires setting the `inferenceModels` configuration key. Its value is a list of publisher model IDs, and `claude-sonnet-5` is an example of such an ID. This requirement is in addition to the authentication keys, such as `inferenceVertexCredentialsFile` or the OAuth client keys, and provider keys such as `inferenceVertexRegion`, which names the GCP region where your Claude models are deployed.